**Memory store limit per Managed Agents session**

Memory stores in Claude Managed Agents are workspace-scoped collections of text documents that let an agent keep information across sessions. The feature is in beta. A single session supports a maximum of 8 of them. Each one is attached as a `memory_store` entry in the session's `resources` array, and since stores can be attached only when the session is created, all of them have to be chosen at that point.